**I stored my MCP tunnel token in a Secret under a key called `token`. Can I tell the Helm chart to read that key?**

No. Under manual provisioning, Anthropic's chart for MCP tunnels on Claude Platform (research preview) lets you choose the names of its two Secrets, but the keys inside them are fixed. The token Secret must have `tunnel-token`; the certificate Secret must have `tls.crt` and `tls.key`. Create them with the right keys in the `mcp-tunnel` namespace:

```bash
kubectl -n mcp-tunnel create secret generic mcp-tunnel-token \
  --from-literal=tunnel-token='eyJ...'
kubectl -n mcp-tunnel create secret generic mcp-tunnel-cert \
  --from-file=tls.crt=data/tls.crt \
  --from-file=tls.key=data/tls.key
```

Replace `eyJ...` with the token from the Claude Console. The names you pick go into `external.tunnelTokenSecretName` and `external.serverCertSecretName`.